One error in an industrial setting can extend a power outage, halt a production line or waste millions in inventory. The conditions are demanding too: gloved engineers have no way to type into a chatbot, offshore wind farms lack signal, and factories run machinery that is 40 years old. These points come from Anthropic's customer story about IFS Nexus Black, which uses them to explain why industrial AI has to function in the real environments where companies operate.